Wen splits a large refactor into three pull requests, each opened against the branch beneath it. She wonders whether the reviewer will re-read everything below her top layer, and whether a settings change she made in the bottom branch already applies.

The pull request review crew (`pr-review-crew` in anthropics/claude-quickstarts) reviews a stacked pull request, meaning one into another branch, against that branch. It therefore sees only that pull request's own change, and each of Wen's layers is reviewed for what it adds.

Settings work differently. The crew's `crew.toml`, its rules files and its protected paths still come from the default branch, never from the branch below. An edit to `crew.toml` in Wen's bottom branch does not govern the review of the layers above it.